`BrowserHoverConfig`, `BrowserJavaScriptExecConfig` and `BrowserKeyConfig` are config override objects in the Claude Messages API. Each belongs to a single action of the browser toolset. `BrowserHoverConfig` carries the config overrides for `hover`, `BrowserJavaScriptExecConfig` carries those for `javascript_exec`, and `BrowserKeyConfig` carries those for `key`. Other browser actions have matching objects of their own, for example `BrowserHoldKeyConfig` for `hold_key`.